**Chaining on the result of `accumulate(event)`**

`messageAccumulator.accumulate(event)` can be followed directly by `.contentBlockDelta()` in the Anthropic Java SDK, so one `subscribe()` lambda both records an event and prints its text. The asynchronous pattern then calls `onCompleteFuture().join()` to wait for the Claude stream to end, and only afterward reads the assembled `Message` from the `MessageAccumulator`.

```java
MessageAccumulator messageAccumulator = MessageAccumulator.create();

client.async().messages()
    .createStreaming(createParams)
    .subscribe(event -> messageAccumulator.accumulate(event).contentBlockDelta().stream()
        .flatMap(deltaEvent -> deltaEvent.delta().text().stream())
        .forEach(textDelta -> IO.print(textDelta.text())))
    .onCompleteFuture()
    .join();

Message message = messageAccumulator.message();
```